Something on the application's server has to begin the sign-in when a user picks Claude, and the button needs to know where that is. The developer builds a back-end route that starts the sign-in, then writes its path into the link. In Anthropic's sample the path is `/auth/claude`:

```html
<a class="claude-button" href="/auth/claude">
```

That link target is the `href` of the Claude sign-in button. The button is part of Claude Platform OAuth, which is in beta and might not be suitable for production use.